Among the Opus models, one version is absent from the Microsoft Foundry (hosted on Azure) list for mid-conversation system messages, the Messages API feature that adds a system instruction after a conversation has started. The same version does appear for Microsoft Foundry (hosted on Anthropic), Claude Models on Google Cloud (Google managed), Claude Platform on AWS and Amazon Bedrock (bedrock-runtime), the last through InvokeModel and not Converse. That version is Claude Opus 5.6, so a Foundry developer who wants it with this feature finds it listed under Anthropic hosting.